**Suggestions that don't fit the new channel**

Priya runs operations for a furniture retailer and has just joined a Slack channel for warehouse logistics. In another channel, she watched the team's AI assistant handle all kinds of requests, so she assumes it can do the same here and is about to ask it for ideas.

The assistant is Claude Tag, which people address as `@Claude` in Slack, and what it can do differs from one channel to the next. Priya's first message in the new channel should establish that ground:

```text
@Claude what can you access from this channel?
```

Without this step, Claude may suggest tasks that it can't carry out in this particular channel. Once Priya has the answer, she can choose requests that match what is available in the logistics channel instead of what she saw elsewhere.